**Q: Where do a username and password go when Claude has to sign in to something during a computer use run? I was about to paste them into the middle of a sentence.**

They do go in the prompt, but wrap them in XML tags such as `<robot_credentials>`:

```xml
<robot_credentials>
username: inventory-bot
password: YOUR_PASSWORD
</robot_credentials>
```

Weigh the risk before you do it. Running Claude's computer use tool inside applications that require a login raises the risk of bad outcomes from prompt injection. Read Anthropic's guidance on mitigating jailbreaks and prompt injections first, and hand the model credentials only after that review. The tags are a way to deliver the login details, and the warning still applies when you use them.